Key performance indicators, or KPIs, are the subject of three tools that Claude can gain from a marketplace plugin: `get_kpi_metrics`, `get_kpi_guidance` and `get_kpi_non_gaap` (GAAP stands for generally accepted accounting principles). The same plugin offers `get_earnings` for earnings, along with `get_filings` and `get_filing_items` for filings. These six tools appear on the Claude marketplace listing for Financial Datasets, which provides U.S. stock market data.